**I'm setting up Claude for Legal's `privacy-legal` plugin for an in-house team. Is `matter-workspace` something every user is supposed to configure?**

No. The `/privacy-legal:matter-workspace` command is for multi-client private practice only, so it isn't aimed at an in-house team.

```
/privacy-legal:matter-workspace
```

For practices that do serve several clients, the command manages matter workspaces and offers five options: new, list, switch, close and none. The skill behind it creates, lists, switches and closes those workspaces, and it isolates each client or matter so that context does not leak from one to another.